The tax-season-organizer skill belongs to Anthropic's Small Business plugin, published in the GitHub repository anthropics/knowledge-work-plugins at `small-business/skills/tax-season-organizer/SKILL.md`. What it produces is preparation material for the business owner's accountant, a CPA, and it is not tax advice. Its framing note tells Claude to make that distinction early in the conversation and to spell out every assumption, so that the accountant can adjust the work.